I run payroll for a small team and I'm new to these assistant add-ons. My guess is that the Zoho Payroll one for Claude only looks things up, like showing me a payslip. Have I got that right?

No, its Claude marketplace listing claims considerably more than read access. The Zoho Payroll MCP connector, in the listing's words, "can create, run, track, and manage pay runs, employees, salary components, payslips, and reimbursements." Tracking is one of four verbs there, alongside creating, running and managing. Payslips are one of five kinds of items it covers, the other four being pay runs, employees, salary components and reimbursements. An assistant using the Zoho Payroll connector is therefore described as able to act on payroll records as well as follow them.